Christian Kleinerman, EVP of Product at Snowflake, called Snowflake's partnership with Anthropic "a massive leap forward" in Anthropic's case study on the company. Kleinerman described the partnership as bringing Anthropic's models to customers' enterprise data "where it already lives, within the security and governance boundaries of the AI Data Cloud," and said this "will unleash new ways for businesses to harness this data."